NVIDIA OpenShell blocks anything that a rule doesn't allow, and it logs every decision. The rules concern the tools, files, network connections, and data that an agent can reach. Anthropic's Claude changelog described both behaviors on Sep 28, 2026, in the entry announcing that OpenShell can serve as the runtime for self-hosted sandboxes in Claude Managed Agents (public beta).